At least one year separates this model's release from any retirement. The release came on December 21, 2026, when the model was marked latest with the status Active, and retirement will come no sooner than December 21, 2027. A team scheduling work around `claude-opus-5-6` can treat the second date as a lower bound. Both dates apply to Claude Opus 5.6.